An environment that is no longer wanted in Claude Managed Agents (beta) can be handled in two ways. Freezing it permanently as read-only, so that new sessions cannot reference it while existing ones keep going, is done with a `POST` to `/v1/environments/{environment_id}/archive`, the ArchiveEnvironment operation, which has no undo. Deleting it is done by sending `DELETE` to `/v1/environments/{environment_id}`; that operation is DeleteEnvironment, and its response status is 204.